A developer maintaining an invoicing product checks on his connector in the Claude Console. He submitted it for review last week, yet its status now reads **Test link only**, as though he had never asked. A colleague changed the product's OAuth app the day before, and that change put the app into review.

The status follows from how review requests work for sign-up from your connector, a beta feature that offers **Continue with Claude** in a dialog box when people add a connector in Claude. An app change that starts a review cancels the open connector request, and the connectors in that request go back to **Test link only** or **Not approved**.

Either status after such a change is therefore consistent with a cancellation. His connectors are listed under **Connectors** on the app's **Settings** tab. He should wait for the app's review to end and then request the connector review again.